**`BetaMessageBatchResult`**

`BetaMessageBatchResult` is the type in the Claude API's beta Message Batches API that holds the processing result for a request in a Message Batch. It is a union, so each value is one of four types: `BetaMessageBatchSucceededResult`, `BetaMessageBatchErroredResult`, `BetaMessageBatchCanceledResult` or `BetaMessageBatchExpiredResult`.

```
BetaMessageBatchResult = BetaMessageBatchSucceededResult or BetaMessageBatchErroredResult or BetaMessageBatchCanceledResult or BetaMessageBatchExpiredResult
```